Take a self-hosted Claude Managed Agents (beta) session that went `idle` with `requires_action` just after a claim, while the worker's log shows `something already exists at the memory store's path`. The operator first deals with the host by removing the named directory, which loses any unsynced edits in it. The failed work then has to return to the queue so that a new claim can attempt the memory store mount again. Sending `user.interrupt` to the session does that.